When new scopes have been added to a Zoom app in Marketplace, users often have to reauthorize before those permissions are actually granted. For example, a developer who adds `chat_channel:read` for the Team Chat API should expect that users may need to authorize the app again. This warning is the "Pitfall" entry in the scopes reference of the team-chat skill, which belongs to the partner-built Zoom plugin for Claude in the anthropics/knowledge-work-plugins GitHub repository.